A pottery studio's kiln-booking bot hangs, running the same booking over and over. Its developer wrote the repeating part by hand in Python and forgot to store the newest reply in the variable that the `while` condition checks.

One pass of a hand-written agentic loop on the Claude API has a set order. Find the `tool_use` block or blocks (Claude's requests to run tools) in `response.content`. Run each tool. Append Claude's reply to `messages` as an assistant message. Append a user message with the `tool_result` blocks that carry the outcomes. Finally, call the API again and assign what comes back to `response`.

```python
while response.stop_reason == "tool_use":
    tool_results = []
    for block in response.content:
        if block.type == "tool_use":
            result = run_tool(block.name, block.input)
            tool_results.append({"type": "tool_result", "tool_use_id": block.id,
                                 "content": json.dumps(result)})
    messages.append({"role": "assistant", "content": response.content})
    messages.append({"role": "user", "content": tool_results})
    response = client.messages.create(
        model="claude-opus-5-6", max_tokens=1024, tools=tools, messages=messages,
    )
```

`run_tool` is the studio's own function.